A QA tester is looking at several versions of one stored memory and cannot tell which of them is live. She searches for a marker that says "latest" and finds none.

No such marker exists: memory versions don't have a flag that marks the latest one. The information sits on the memory itself. The `anthropic_beta_bedrock_memories` data source in the Anthropic Terraform provider returns a field named `memory_version_id` for each memory. It holds the ID, of the form `memver_...`, of the memory version that contains the memory's current content.

Her procedure has two steps. She reads `memory_version_id` from the memory's entry in the `items` list, then compares the IDs of the versions in front of her with that value. The version whose ID matches is the one holding the current content.